When a region gives up retrying validation of a customer-managed encryption key for Claude on Google Cloud's Agent Platform, the way to restart it is to send that region a key again. No new key is needed, because the one already configured can be resent. The reason the region cannot use the key is in the `error` field. In the Claude API's beta Google-managed data controls, this state appears as `type: "failed"` in the region's entry of the `cmek` control's `status` map.